**Marketplace: owner and source**

Marketplaces are the containers that hold plugins in the Claude Enterprise Plugins API, and two properties describe each one. The owner is either the organization or, for a personal marketplace, an individual member. The source tells how plugins get in. With `manual`, they are uploaded, either in claude.ai or, only when the marketplace belongs to the organization, through the Plugins API. With `github`, `gitlab` or `public_git`, they are synchronized from a Git repository that the marketplace's owner connected.